A runbook draft at a vinyl-record marketplace lists three steps for using the company's own encryption key with a Claude workspace, but two engineers disagree about their order.

The Admin API handles customer-managed encryption keys (CMEK) as external keys, and the sequence is register, validate, attach. In the Python SDK, all three sit under `client.beta.organization`:

```python
key = client.beta.organization.external_keys.create(
    display_name="prod-key", geo="us",
    provider_config={"type": "aws", "kms_arn": "arn:aws:kms:..."},
)
client.beta.organization.external_keys.validate(key.id)
client.beta.organization.workspaces.update("wrkspc_...", external_key_id=key.id)
```

Registration comes first and returns the `key.id` that both later calls take. Validation follows, and attaching is last. Attaching is an update to the workspace, through `external_key_id`. The runbook should note one exception: on Claude Platform on AWS the client is different and the validate step does not exist.